Going from initial setup to production deployment in Dataverse without switching among multiple tools and skills is what one plugin for coding agents claims to allow. The user speaks to the agent in natural language throughout, whether the job is to build a table or form, import or generate data, query and analyze records, deploy a solution across environments, or manage the tenant. This claim comes from the Claude marketplace listing of the Microsoft Dataverse plugin.